**The three conflict cases for `access: "read_write"`**

`access: "read_write"` stores can end up in conflict, meaning that a memory changed both in the store and in the sandbox since the previous sync. In Claude Managed Agents self-hosted sandboxes (beta), the worker on your host settles each conflict at its next sync:

| Store | Sandbox | Outcome |
| --- | --- | --- |
| Changed | Changed | File is overwritten by the store's version |
| Changed | Deleted | Store's version is written back to the sandbox |
| Deleted | Changed | Memory is created again from the file |

The agent loses its edit or deletion in the first two cases.